An attacker-authored project could raise its own sandbox permissions if a program embedding Anthropic Sandbox Runtime (srt) took a certain macOS setting from files inside the checked-out repository. For that reason the srt README tells embedders that trusted user-level configuration should be the sole origin of the setting and that project-local files never should be. The setting in question is `allowAppleEvents`, which permits Apple Events and Launch Services open requests from the sandbox.